**I set `supports1m`, so why do most sessions still stop at 200K?**

*We serve a model called `acme-claude-large` with a 1M window. It isn't an alias of a native-1M Claude model. This is Claude Desktop on third-party (3P).*

On its own, `supports1m` gives the larger window only to sessions that a user starts on the separate **1M context window** entry in the picker. Add `prefer1m` too:

```json
{
  "inferenceModels": [
    {
      "name": "acme-claude-large",
      "supports1m": true,
      "prefer1m": true
    }
  ]
}
```

Once users relaunch Claude Desktop, new chats, tasks, and Code sessions on that model request the 1M context window from your provider. Set these fields only if your deployment accepts 1M-token requests for the model.